**Automatic resuming: an unfinished turn versus a failed request**

Automatic resuming in the Claude SDK, part of the Resumable Messages beta, has two unfinished outcomes. In the first, the turn reaches your limit or has no token, and the SDK gives you the turn as it stands; an incomplete block appears in `incomplete_content`, and `content` can be empty. In the second, a resuming request fails. The call then returns that request's error without a token, and the turn has to be started again.